`composer require` installs the Anthropic PHP SDK for use with Claude Managed Agents, and the command takes two package names. One is the SDK itself, `anthropic-ai/sdk`, and the other is Guzzle, `guzzlehttp/guzzle`. Both are added in a single step:

```bash
composer require "anthropic-ai/sdk" "guzzlehttp/guzzle"
```

After installation, PHP code can construct `Anthropic\Client` and reach the Managed Agents methods under `$client->beta`. Anthropic's PHP examples for Managed Agents need SDK version 1.0.0 or later.